**My environment uses `limited` networking in Claude's beta Environments API. Is there anything extra I have to turn on before I can specify packages?**

Yes, one setting. In the Claude platform's beta Environments API, packages are specified through the `BetaPackagesParams` object. Under `limited` networking, using that object requires `networking.allow_package_managers` to be `true`. So if you want a `pip` package such as `package==1.0.0` in an environment whose networking is `limited`, set `networking.allow_package_managers` to `true` in addition to listing the package. The requirement is stated for the `limited` networking case specifically.